**Following one session through an afternoon: what Claude Managed Agents remembers**

State is easiest to understand on a timeline. This one follows a data-cleaning task on Claude Managed Agents, Anthropic's beta harness for autonomous agents. The unit being followed is a session: a live instance of an agent in an environment, launched by referencing an agent and an environment configuration, and devoted to one task and its outputs.

**13:00.** The application starts the session and sends "normalize the dates in these CSV files" as an event. Events are the messages that an application and its agent exchange, and they include user turns, tool results and status updates.

**13:05.** Claude runs tools without being prompted for each one. Results stream to the application through server-sent events (SSE).

**13:20.** The analyst sends a further user event asking for day-first dates in one file, which guides the agent while it runs. An interrupt was also available had she wanted to change direction.

**15:00.** She asks for a summary table. The cleaned files are still in the filesystem and the earlier conversation is still in the history, because both persist across interactions within a stateful session.

**16:30.** A colleague wants to know which instructions were given. The service has kept the event history, and the application fetches all of it.

**Afterward.** The transcript remains until someone deletes it. Finishing the task does not remove it.

This persistence has a consequence for data retention. Claude Managed Agents is not eligible for Zero Data Retention (ZDR), and the one exception is self-hosted Managed Agents under Legacy ZDR.